**Preparing files before a multi-app request to Claude**

Before asking Claude to summarize a Word document into PowerPoint slides, open the document and the target presentation yourself, open the Claude add-in in each app, and confirm that working across apps is enabled. That preparation falls to you because Claude has no direct way to create a file, open or close one, or switch between them. This limit applies to working across Microsoft 365 apps with the Claude for M365 add-ins, offered on paid plans and unsupported via Amazon Bedrock, Google Cloud Vertex AI, Microsoft Foundry, or an LLM gateway.